**Tone posture in /demand-intake**

Tone posture is question 11 in the `/demand-intake` skill, which gathers context for demand letters in Anthropic's claude-for-legal repository. The tone itself (measured, assertive or aggressive) is captured earlier in the intake. At this step the skill tells Claude to probe the trade-off if the user picked a stronger or weaker tone than the facts seem to warrant. The skill notes that an aggressive tone burns the relationship, and that `measured` is usually the right call when the sender wants to keep the business relationship but needs to protect its legal position.